Searching replies for phrases like "I can't help with that" is how a pest-control advice app currently detects that Claude declined a homeowner's question. The phrase list says nothing about why, and the developer fears it will need separate versions for the different Claude models the app uses.

The Claude Messages API marks these cases in structured fields. A refusal response carries this stop reason:

```json
"stop_reason": "refusal"
```

The same response also includes a `stop_details` object, which identifies the policy category that triggered the refusal. That object is included on every model, so one handler serves the whole app whether a request went to `claude-opus-5-6` or `claude-haiku-5-5`.

The phrase list can be replaced with two steps. First, the app checks whether `stop_reason` is `"refusal"` rather than a value such as `"end_turn"`. If it is, the app reads `stop_details` and records the category next to the question.